To lower spending on a Claude-powered agent that writes SQL for a sales dashboard, an analyst proposes adding a 400-token description of common tables to the system prompt. The hope is that the agent will skip one schema lookup per question.

In an eval hill-climb aimed at cost, where each round tests a change against a fixed eval, a prompt-text candidate is priced before it gets a round. Multiply the instruction's per-request input tokens by the requests per case, then set that against the predicted saving. This agent makes about 10 requests per case, so the addition sends 400 × 10 = 4,000 more input tokens each time. The skipped lookup is predicted to save roughly 1,500 input tokens per case. On those figures the candidate is disqualified on paper, and the round goes to another idea.